**Q: I saw something called Personal Finance in my Claude sidebar. If I hook up my accounts, can Claude pay my bills or shift money into my brokerage?**

No. Personal Finance in Claude is read-only: it can't move, manage, or invest your money. What it does is let you link bank, credit card, loan, and investment accounts to Claude, view your balances and spending together on one page, and ask Claude questions about your own money. So you could ask which subscriptions you're paying for, but any payment or transfer has to be made outside Personal Finance. It also isn't designed to give investment advice; its purpose is helping you understand your finances. The feature is in beta on Pro, Max, and Ultra plans in the US only.